# How to set up a Python project for an MCP chatbot client

The Model Context Protocol (MCP) tutorial "Build an MCP client" (docs version 2026-07-28) produces a chatbot, powered by a large language model, that connects to MCP servers. The goal is a client of your own that can integrate with all MCP servers. Going through the "Build an MCP Server" tutorial beforehand helps, because it shows how clients and servers communicate. These steps prepare the Python version of the client.

**1. Check the machine.** The Python client runs on macOS, Windows, or Linux. It needs Python 3.11 or higher, the latest version of `uv`, and version 2.4.0 or higher of the Python MCP SDK.

**2. Create the project.** On macOS or Linux, run:

```bash
uv init mcp-client
cd mcp-client
uv venv
source .venv/bin/activate
uv add mcp anthropic python-dotenv
touch client.py
```

The Windows PowerShell sequence differs in two lines, the activation of the virtual environment and the creation of the main file:

```powershell
uv init mcp-client
cd mcp-client
uv venv
.venv\Scripts\activate
uv add mcp anthropic python-dotenv
new-item client.py
```

**3. Store the API key.** Get an Anthropic API key from the Claude Console and write it to a `.env` file. Then list that file in `.gitignore`, because `ANTHROPIC_API_KEY` has to stay secure.

```bash
echo "ANTHROPIC_API_KEY=your-api-key-goes-here" > .env
echo ".env" >> .gitignore
```

**4. Load the key in code.** Near the top of `client.py`, the `python-dotenv` package reads the variables from `.env` into the environment:

```python
from dotenv import load_dotenv

load_dotenv()  # load environment variables from .env
```